**Smallest starter file for Anthropic on Terraform?**

*Empty folder, no resources yet. Just show me the skeleton.*

Create `main.tf` in that empty directory with three blocks: one that names the provider, one input variable and one that configures the provider.

```hcl
terraform {
  required_providers {
    anthropic = {
      source = "anthropics/anthropic"
    }
  }
}

variable "organization_id" {
  type = string
}

provider "anthropic" {
  organization_id = var.organization_id
}
```

Then run `terraform init`, which installs the Anthropic Terraform provider from the Terraform Registry. The `source` value `anthropics/anthropic` is the only official address, so copy it exactly. The `organization_id` argument pins the configuration to one Anthropic organization, and every plan verifies your credentials against it. The provider is in beta and requires Terraform 1.11 or later plus the `ant` CLI.